The learner workbook in the Claude Academy course AI Fluency for pK-12 Train the Trainer keeps each learner's responses on that learner's own device. The workbook is the asset a trainer passes to the people they train, and what a participant enters for activities such as the warm-up reflection or the closing commitment remains on the device that participant is using.